**Q: How does a headless Zoom bot in a container get a speaker and a microphone?**

It uses virtual ones made with PulseAudio. The `setup-pulseaudio.sh` script in the Zoom plugin's Linux transcription bot guide (anthropics/knowledge-work-plugins) configures PulseAudio for headless operation in three commands. The first starts the daemon. The other two each load `module-null-sink`, once with the sink name `virtual_speaker` for the virtual speaker and once with `virtual_mic` for the virtual microphone.

```bash
#!/bin/bash
pulseaudio --start --exit-idle-time=-1
pactl load-module module-null-sink sink_name=virtual_speaker
pactl load-module module-null-sink sink_name=virtual_mic
echo "PulseAudio configured for headless operation"
```

Both devices use the same module and differ only in `sink_name`. The guide's Dockerfile copies the script to `/app/` and lists it ahead of `transcription_bot` in its `CMD`.